**Which endpoint undoes an installation setting on an org-owned plugin, and what key scope does it need?**

Use `DELETE /v1/organizations/plugins/{plugin_id}/installation_settings/{target}` in the Plugins API, which is available to Claude Enterprise organizations only. An installation setting controls who can use an organization-owned plugin, and each call removes the setting for a single target. Put the literal `organization` in `{target}` to remove the plugin's own organization-wide setting, or a group's `rbac_group_` ID to remove that group's setting. Any other value returns `400`.

The call needs an Enterprise Admin API key with the `write:plugins` scope. It applies to organization-owned plugins only; a member-owned plugin has shares instead and returns `404`.